**Customer-managed keys under EFS ZDR**

A customer-managed key, when used under Enterprise Frontier Safeguards zero data retention (EFS ZDR), turns off structured outputs with Claude Fable and Claude Mythos models. EFS ZDR is a beta data handling arrangement for the Claude API. Structured outputs are the Messages API feature that works from a JSON schema, and their general ZDR rating is "Yes (qualified)".